Oskar, a screenwriter, brainstormed a plot aloud with Claude during a long walk. Back home he hunts for an audio file to replay the session.

What Oskar has is the written version. By default, Anthropic doesn't keep audio from conversations in Claude's voice mode. His speech was converted to text, the recording was deleted, and the transcript was saved in his chat history just like a typed chat, so that is where he should look. There is one opt-in exception: people on Free, Pro, Max, and Ultra plans can choose to share their voice recordings with Anthropic to help improve voice mode and dictation. Unless Oskar makes that choice, the audio itself isn't kept.